**One command, taken apart: `renew-cert` for MCP tunnels**

Operators of MCP tunnels on Claude Platform (research preview) must track when the tunnel's server certificate expires and renew it beforehand. On a Docker Compose deployment with programmatic access, this line, run from `mcp-tunnel/`, handles renewal:

```bash
docker compose run --rm setup renew-cert --output=dir:/data --renew-before=720h
```

**`setup`** names the Compose service for the setup component, the same one used at install.

**`renew-cert --output=dir:/data`** is what the container receives as arguments. The service's own `command` contains the `init` arguments, and these CLI arguments take its place, so `init` does not run. The `entrypoint` is preserved. Without the last flag, the process is `/setup renew-cert --output=dir:/data`.

**`--renew-before=720h`** is optional. It turns the command into a no-op as long as more than 30 days of validity are left, which makes the line safe to run on a fixed schedule. A certificate with 50 days remaining, for example, is left alone.

**What follows the command.** No restart step is needed. The tunnel proxy polls the file configured as `tls.cert_file` and reloads it automatically, whether the setup component or `openssl` produced the certificate. Do not carry this habit over to tunnel token rotation, which requires `docker compose up -d cloudflared` to restart cloudflared with the new token.

**When the command does not apply.** A manually provisioned deployment has no `setup` service. There you sign a new `data/tls.crt` using `openssl` and the CA you already have.